# Planning memo: an operations assistant with a large tool catalog

The assistant uses the Claude Messages API with the MCP connector, computer use and the tool search tool. Tool search lets definitions marked with `defer_loading` stay out of the initial prompt and load on demand. Four choices remain.

**Search algorithm.** Tool search is a server tool with no beta header, offered as `tool_search_tool_regex_20251119` and `tool_search_tool_bm25_20251119`. They are two algorithms released together, and neither replaces the other, so we will try both. The undated aliases `tool_search_tool_regex` and `tool_search_tool_bm25` resolve to the latest dated version.

**MCP version.** The `mcp_toolset` type looks like one of those aliases but is not. It has no date-based versions at all. Its version comes from the `anthropic-beta` header, and we must send a value that our platform accepts: `mcp-client-2026-11-21`, `mcp-client-2026-09-15` or `mcp-client-2025-11-20`.

**Deferring computer use.** `computer_toolset_20260801` is a client toolset, one entry covering a fixed set of member tools that our application executes. Tool search loads and expands it as a single definition. We therefore set `defer_loading` on each member inside `configs`, with one value for all enabled members. Putting the field on the entry, or mixing values, returns an `invalid_request_error`. Once every enabled member defers, only a tool search tool that is not itself deferred can surface the toolset, so that tool must be in the same request.

**Cache breakpoint.** Deferred definitions are not part of the cached prefix. The `cache_control` marker goes on a non-deferred tool and stays off the deferred toolset entry.